"A certificate or token is unknown" describes an item on a Claude Enterprise MCP tunnel that no cluster or host uses and no Owner recognizes. The Owner revokes it, with one exception: when a running proxy might still serve a certificate authority (CA) that fits an additional-CA case and has no recorded fingerprint, no certificate on the tunnel is revoked. Revoked or not, the finding leads to the response to a compromised MCP tunnel.